**Tokens are not the only charge when a file moves to the sandbox**

A developer who takes a large table out of a Claude API prompt and lets Claude compute over it in a sandbox will see input tokens fall, yet a comparison based on tokens alone misses a line item. Past a free allowance, the sandbox is billed by the hour. That charge is the container time of code execution, and it belongs in any estimate of whether the Files API plus code execution is cheaper than inlining the file.